Some teams have a product that deploys custom agents at a pace their engineers cannot match by hand-building each one. For teams in that position, Anthropic pointed on October 5, 2026 to one company's approach as a useful reference point, observing that the hardest part is often the work that follows the initial build. That observation covered both agents and meta-agents, which are agents that build other agents. The company was Cresta, and the example was Conductor, its agent builder on the Claude Agent SDK.